**The Claude Plugins API isn't beta anymore, so bumping our SDK version should be a no-op for our plugin scan alerts, shouldn't it?**

Don't assume so. When the Plugins API came out of beta on December 14, 2026, the spelling of `content_scan.reason` came to depend on the `ce-plugins-2026-09-01` beta header. SDK and `ant` CLI releases that sent the header kept receiving hyphens, such as `credential-exposure`. Requests without it got underscores, such as `credential_exposure`. An alert that compares against the hyphenated string would stop matching once your requests no longer carry the header, so check that code before you upgrade the SDK or CLI. This Python helper accepts both spellings:

```python
def is_credential_exposure(reason: str) -> bool:
    return reason.replace("-", "_") == "credential_exposure"
```